# From submission to listing in the Claude Connectors Directory

A connector is an MCP server that provides tools and data to Claude. Authors of remote, internet-hosted MCP servers, including MCP Apps, submit them to the Connectors Directory through the developer portal at claude.ai/directory/manage, choosing **MCP connector**. Any paid Claude plan can submit. What follows the final **Review and submit** step happens in stages.

The first stage is automatic. Anthropic scans the submission for policy compliance, and the default outcome is approval as a Community connector. Community is one of the directory's labels, and Verified is another.

A second stage applies only to some submissions: a review by a person. No fixed duration is attached to it, because the wait depends on how many submissions are in the queue. The developer portal is where the author follows progress, since it displays both the submission's status and whatever feedback a reviewer has left.

Approval and listing are separate events. An approved connector enters the directory when someone opens its page in the portal and selects **Publish**. One kind of listing has an extra condition. If the author selected **Users connect to different URLs** in the Connection step and chose either **Multiple URLs** or **URL pattern**, publishing is possible only after the listing has the **Verified** label.

The last stage begins at publication. From then on, the author gets server health and usage metrics for the connector. The listing's URL slug also becomes permanent once the connector is published, so the author should be satisfied with it before selecting **Publish**.